Amara built the customer support widget on her company's website, and now she has been asked to bring support into the iPhone app. She wonders whether the setup and teardown logic from the website carries over.

She should not assume so. According to the Contact Center iOS runbook in the partner-built Zoom plugin (anthropics/knowledge-work-plugins), the Zoom Contact Center app path and the web embed path have different lifecycle rules. The runbook's first step, confirming the integration surface, therefore asks for the channel target and the integration mode for iOS to be confirmed before any other check.

For mobile SDKs, the same step names two more things to verify: the native service lifecycle, and the order in which listeners are registered. Listeners are the pieces of app code that receive the SDK's event callbacks. Amara writes down her channel and mode, then checks both items in the native code.